Partner teams keep messaging Amara to ask whether her logistics company's Model Context Protocol (MCP) server accepts connections from unattended backend services. She has been answering by hand and pointing to a wiki note.

The server can announce this itself. It already accepts tokens under the MCP OAuth Client Credentials extension, which lets automated clients authenticate with application credentials and no user login. To advertise that, the server lists the extension identifier with an empty object under `result.capabilities.extensions` in its `server/discover` response:

```jsonc
{
  "jsonrpc": "2.0",
  "id": 1,
  "result": {
    // Other fields...
    "capabilities": {
      "extensions": {
        "io.modelcontextprotocol/oauth-client-credentials": {},
      },
    },
  },
}
```

Advertising is optional but recommended for discoverability. It does not replace the mandatory work: the server must still validate the token and its audience on each request and check the scopes required for the operation.